Volunteers who run a neighborhood tool-lending site hate duplicate borrowers. Their code strips dots and `+` suffixes from addresses, so `ana.ruiz+tools@example.com` becomes `anaruiz@example.com`, and then it inserts or updates a row keyed on the result.

Both habits must change for Sign in with Claude, a beta service. When the site compares a stored address with the `email` claim in the ID token, it keeps the dots and anything after a `+`. The two addresses above differ, so the stored account doesn't have this borrower's address and stays unchanged.

The insert-or-update, called an upsert, is ruled out unless it follows every rule of Step 5, the step that creates or links the user's account. The same condition applies to an authentication library that links accounts by email address. Step 5's rules include looking up by the `sub` claim first and checking `email_verified`.